**Q: Is there a way to test that an external key config in the Claude API actually works with our key management service?**

There is a dedicated operation for it, Validate External Key, among the Claude API's beta organization endpoints:

```
POST /v1/organizations/external_keys/{external_key_id}/validate
```

It validates the external key config named by `external_key_id` against the customer's KMS (key management service). The check is an encrypt/decrypt roundtrip. The outcome comes back in an `ExternalKeyValidateResponse` object, whose `status` is `"success"` when the roundtrip succeeded and `"failure"` when it failed or timed out. Both outcomes return HTTP 200, so the `status` field is the place to look for the result.